Researchers using a newspaper-archive assistant notice a stall. While a slow text-recognition job processes scanned pages, Claude sometimes requests an index search and a pause in a single response, and the search result isn't delivered until the scan completes.

The app uses async tools on the Claude Messages API. The scan was answered with a `running` result, and the pause is a call to `wait`, the tool Claude uses when waiting for a late result. The app holds every wait call, which is the cause of the stall.

Anthropic's example Python loop holds a wait call only when `wait` is the sole call in the response and a call is running. When Claude calls `wait` together with another tool, the loop answers every call right away, because holding the wait call would delay the other tool's first result. Late results that are ready go in that same message.